A teaching assistant, Amara, has to run a student's submitted program once on her Windows machine. She normally lets sandboxed commands read her per-user tools, but for this single run she wants nothing in her user folder visible, and she doesn't want to redo her setup afterwards.

Anthropic Sandbox Runtime (srt), in alpha on Windows, covers this with one entry in the `filesystem` block of that session's configuration:

```
denyRead: ['~']
```

This makes the whole user profile unreadable for that session. It works because a session's `denyRead` entries apply on top of the profile read grant, the recorded grant that opens parts of the profile to the sandbox, and are released when the session ends. The grant itself is untouched, so the next session Amara starts without that entry reads the profile again.